**Q: Our MCP tunnel in Claude Enterprise was compromised and we archived it. Do the connectors that used it need cleaning up too, and who does that?**

Yes, removing them is a separate step, and it belongs to an Owner (someone with the Owner or Primary Owner role). The Owner opens **Organization settings > Connectors** at claude.ai/admin-settings/connectors and removes each custom connector that points at the compromised tunnel's domain. If that tunnel's connectors are already removed, skip the step.

Expect to add connectors again once the replacement tunnel is set up. Archiving a tunnel is permanent, and the connectors that you add afterward use new URLs.